"I pay for search ads, so can Claude just look at my account?" asks a plumber who has installed Anthropic's Small Business plugin.

Not directly. In the plugin's ad-manager skill, Google Ads has no native connector. The route in is a Zapier connection built with `build-connector`, and the skill has Claude offer that once when the owner runs ads on Google. What comes through depends on the connection itself: Claude can pull whatever the connected Zapier actions expose.

If the plumber would rather not set that up, he is not stuck. CSV export still works when no connection exists, so he can download his campaign figures from Google Ads as a file and hand that over instead.